Every afternoon, Lena, a senior developer, reads an AI agent's output line by line and sends it back with corrections. She is the first reviewer of everything the agent produces, and getting a piece of work to its final state takes longer than she hoped.

One readiness check in Claude Academy's course "Building Effective Human-Agent Teams" addresses her bottleneck. On a team of people and agents, an agent's key work should be checked before a person sees it. The course names three ways to do that: a rubric, a test, or a second agent acting as reviewer. Such a check cuts the time it takes to finalize the agent's work.

Lena can identify the agent's key deliverables and give each one a check, for example a test for code changes and a rubric for written summaries, ahead of her own review.